A platform administrator runs Claude Code through Amazon Bedrock for several teams. Finance asked which of the company's home-grown extensions account for the most spending, and his dashboards of cost and token counts gave him no names to sort by.

The dashboards are fed by Claude Code's OpenTelemetry metrics, which report cost and token use. Claude Code 2.1.359 (January 5, 2027) improved these metrics on Bedrock, Vertex AI, Foundry and gateways that you sign in to: they began naming your own plugins and skills. With those names in the data, he can relate cost and tokens to the plugins and skills his teams built.

Anyone who would prefer the metrics without those names can hide them with an environment variable:

```
OTEL_LOG_TOOL_DETAILS=0
```